**Why a tool you switched off is missing from a scheduled run**

Suppose you turn off a Gmail tool in a Claude conversation and then, in that same conversation, ask Claude to send a morning briefing every weekday. The resulting task can draw on the connectors on your account, but not on the Gmail tool you disabled there. This rule covers Claude scheduled tasks that run in the cloud and were created from a conversation. To keep a tool usable for that kind of task, leave it on in the conversation that creates the task. Scheduling requires a paid Claude plan.